Rashid leads a support-tooling team whose Claude Code plugin has grown messy: one skill covers both refunds and shipping, and two others list nearly the same phrases for when they apply. He wants a checklist for the cleanup. The example-skill template in Anthropic's claude-plugins-official repository lists five best practices for skills, the guidance files Claude uses based on task context.

Keep each skill focused on a single domain, so refunds and shipping become separate skills. Write descriptions that clearly indicate when to activate. Include reference materials in subdirectories for complex skills, such as a `references/` folder. Test that the skill activates for expected queries, which Rashid can do by typing the requests his team really sends. Finally, avoid overlap with other skills' trigger conditions, which means rewording the two descriptions that currently collide.